**Questions about idle release on Claude Code self-hosted runners**

These answers cover runners in Claude Code self-hosted environments, in public beta on Team and Enterprise plans.

*How do I free slots taken by idle sessions?*
Start every runner with `--release-idle-session-min` and a number of minutes, for example `--release-idle-session-min 30`. Sessions idle for that long are released, unless a hold is active.

*Does it affect only scheduled tasks?*
No. Sessions that people start are released on the same terms.

*What value should I pick?*
Stay above the length of people's mid-task pauses. Stay low enough that a scheduled task's run is released before its next run starts.

*What happens when someone writes to a released session?*
It resumes at that next message, without the work it hadn't pushed.

*Why is a session still holding its slot past the limit?*
Some sessions don't count as idle. Examples include a turn that waits on an MCP server's `elicitation/create` request, or on an approval that a non-MCP tool requests while it runs. The idle limit does not release these, so also set `--kill-session-after-min`.

*Can a session outlast the limit while its `nohup` job finishes?*
Yes, on Claude Code v2.1.311 or later. Start the runner with `--hold-idle-file` and keep touching that file from the host. Set `--max-hold-min`, the cap on a hold, above the idle limit. The runner needs a dedicated non-root user, since sessions under `root` could touch the file on their own.

*How soon after the touching stops is the session released?*
The hold ends three minutes after the final `touch`. Within roughly one further minute, the runner logs `idle release no longer held` and releases the session.